# How to vet a Claude Code mod before installing it

A Claude Code mod is a plugin whose event handlers run inside Claude Code under your permissions. After loading, it can touch any file your account can read or write, start programs, use the network, and read an API key kept in an environment variable or a settings file. These steps let you inspect one first.

**1. Consider where it comes from.** Install only from an author and a marketplace you trust.

**2. Get the files without installing.** Cloning the plugin's repository is one way.

**3. List what it does.** From your shell, point `claude plugin validate` at the plugin's directory. This doesn't run the mod.

```bash
claude plugin validate ./some-mod
```

Two lines of the output matter here. `hooks:` names the events that the mod handles. `calls:` names what it asks Claude Code to do, for example reading a file or making a network request.

**4. Check for the built-in guard.** Without the guard, a mod can approve many tool calls that your `deny` or `ask` rules or your `PreToolUse` hooks would otherwise stop. With it loaded, a user's mod by default can't. On Claude Code v2.1.333 or later:

1. Start a local terminal session.
2. Run `/plugin` and open the **Built-in** tab.
3. Search for the `cc-plugin-sec-default` mod.

A check mark on the **Security default** row tells you that the guard is loaded in that session. If the row is absent, or it says `off by your organization`, the guard isn't loaded there.